An App Builder app in Teable is Next.js running on Teable data, and the in-app chat is not the only way to work on one. A user can instead build the app, change it, run it and publish it locally by means of the `teable` command-line tool. Within the Teable plugin in the Claude marketplace, the component meant for this is teable-app-builder.